Claude in Chrome lets Claude access websites and take actions in the browser. It is available on paid plans only, namely Pro, Max, Ultra, Team, and Enterprise. A subscriber can use it from three places: the Chrome side panel, Claude Cowork, and Claude Code. Before starting, users should review Anthropic's guidance titled "Use Claude in Chrome Safely" to understand the risks of browser-based AI.